`authorizationServerMetadata()` builds the RFC 8414 metadata in the example TypeScript Express server for lazy authentication with Claude connectors. The document gives Claude the issuer, the authorization and token endpoints, and the supported scopes, response types, grant types, and code challenge methods. Before using a Client ID Metadata Document (CIMD), Claude checks two of its values: `token_endpoint_auth_methods_supported` and `client_id_metadata_document_supported`.

```ts
function authorizationServerMetadata() {
  return {
    issuer: BASE_URL,
    authorization_endpoint: `${BASE_URL}/authorize`,
    token_endpoint: `${BASE_URL}/token`,
    scopes_supported: ["profile", "orders:read"],
    response_types_supported: ["code"],
    grant_types_supported: ["authorization_code", "refresh_token"],
    token_endpoint_auth_methods_supported: ["none"],
    code_challenge_methods_supported: ["S256"],
    client_id_metadata_document_supported: true,
  };
}
```